The owner of a board game café inherited a chat assistant from a freelancer. It runs on the Claude API and can call functions to find games, hold tables and sign people up for tournaments. She wants a short list to review the work against.

Six recommended practices for effective tool use serve that purpose:

1. Provide detailed descriptions, since Claude relies on them heavily to understand when and how to use each tool.
2. Use specific tool names; `get_current_weather` is better than `weather`.
3. Always validate tool inputs before execution.
4. Handle errors gracefully, returning informative messages so that Claude can adapt.
5. Limit the tool count and keep the set focused, because too many tools can confuse the model.
6. Test tool interactions, verifying in various scenarios that Claude uses the tools correctly.

For her tournament sign-up tool, item three means checking the event and player count before saving anything.